**Q: I saw "DrugBank" while browsing the Claude marketplace. What is it, exactly?**

DrugBank is a plugin in the Claude marketplace that brings DrugBank's Biopharma OS into Claude. Its listing sums it up as "decision-ready biopharma intelligence for drug, target, and pipeline evaluation." DrugBank's stated aim is to let you make faster, defensible calls on drugs, targets and pipelines without leaving Claude. The uses it names are target diligence, landscape analyses, tracking clinical pipelines, benchmarking safety across a drug class, and discovering targets that fit your modality. To use it, you need an active Biopharma OS account.